**Granting a Zoom bot permission for raw recording**

Raw recording by a Meeting SDK bot depends on an account setting and an entitlement, according to the Zoom plugin's Meeting SDK Bot (Linux) guide. The entitlement is called "Raw Data" and comes from Zoom support. The setting, "Allow access to raw data (audio, video, sharing) for Meeting SDK", is enabled by an admin under Admin → Account Settings → Meeting → In Meeting (Advanced). The guide gives these steps for the case where `CanStartRawRecording()` returns an error.

```cpp
IMeetingRecordingController* ctrl =
    meetingService->GetMeetingRecordingController();
ctrl->CanStartRawRecording();
```